A handler that decides quickly can still miss its deadline in Inference hooks, available only to Claude Enterprise organizations. Anthropic measures everything from connecting to your AI security server, through the TLS handshake and the request, to the response, and the single retry must fit inside the same allowance. For file frames, transmission counts as well, which puts big frames on slow links at risk of timing out. The limits involved are the verdict timeout and, for file frames, **File verdict timeout (ms)**.